# Worked Example: Three Claude Code Help Desk Tickets

An engineer who supports a team's Claude Code installation receives three reports in one morning. All three involve signing in, and each has a different answer.

**Ticket 1.** A developer on a shared build machine pastes this line:

```
Failed to refresh OAuth token: the disk that holds the Claude Code config directory (~/.claude by default), or your disk quota on it, is full
```

The developer objects that the disk shows plenty of free space. The engineer points out that the message names two possible causes, a full disk and a full personal quota, so the quota is the one left to check. The place to look is the disk holding the config directory, which is `~/.claude` unless it was changed. The same failure can also be introduced by `Could not refresh your login:`.

**Ticket 2.** A designer reports `The account signed in to Claude Design is on hold`. The engineer tells her to open the link shown in the message, where she can view details or appeal. That advice would be identical for `This Claude Design account is on hold` and for `This account is on hold and can't sign in`.

**Ticket 3.** A third colleague tries to authorize a service from Claude Code and gets:

```
Incompatible auth server: does not support dynamic client registration
```

The engineer directs him to pre-configured OAuth credentials, meaning credentials set up in advance. `This service doesn't accept sign-ins from Claude Code` leads to the same fix, so the engineer records both messages under one entry in the team's notes.